`zoom-websockets` is the partner-built Zoom plugin's skill for receiving Zoom event notifications over a persistent WebSocket connection. The plugin's `zoom-general` skill compares it with webhooks, which use HTTP POST to a public endpoint, and credits it with lower latency and no exposed endpoint. The cost is a more complex setup. `zoom-general` recommends it for real-time, security-sensitive use. The plugin sits in the `anthropics/knowledge-work-plugins` repository.